**What happens between a question and the printed answer**

Text appears in the terminal only after one of two conditions ends the exchange: Claude replies with no tool call, or the turn cap `MAX_TOOL_TURNS` is hit. Before that, each round runs all requested tools over the Model Context Protocol (MCP) session, checks structured output against the declared output schemas, and returns the results, with failed ones flagged `is_error`, alongside Claude's unmodified blocks. The exchange begins with the user's query plus the server's tool definitions. This describes query processing in the Rust client of the MCP "Build an MCP client" tutorial.